**How an `ant` Command Is Built**

The `ant` CLI is the command-line client for the Claude API. Each command names a resource, then an action, then any flags:

```text
ant <resource>[:<subresource>] <action> [flags]
```

A top-level resource needs only its name. In `ant models list`, `models` is the resource and `list` is the action. In `ant messages create --model claude-opus-5-6 --max-tokens 1024 ...`, the resource is `messages`, the action is `create`, and the rest are flags. When one resource is nested inside another, a colon joins the names.

Resources that are still in beta sit in their own namespace, marked by the prefix `beta:`. Agents, sessions, deployments and environments are among them:

```bash
ant beta:agents retrieve --agent-id agent_01...
ant beta:sessions:events list --session-id session_01...
```

The second command shows both ideas at once: `beta:` selects the namespace, and `sessions:events` names the events nested under sessions. Commands in this namespace attach the right `anthropic-beta` header for their resource without being asked. The `--beta <header>` flag exists for overriding that default, such as opting into a different schema version.

Two forms of help make the command set discoverable. `ant --help` prints every resource, and adding `--help` to the end of a subcommand prints that subcommand's flags.

The action also decides how results appear. Commands that create or modify a resource use the `auto` format, which prints indented JSON. List and retrieve commands open the interactive explorer, a terminal interface for browsing a response, when they write to a terminal, and they print indented JSON when their output is piped. The `--format` flag overrides either default.